**I picked quick setup for litigation-legal. If I want to change one thing now, I assume I have to sit through the entire interview?**

You don't. The litigation-legal plugin, from Anthropic's claude-for-legal repository, gives quick-setup users two ways to go further. To redo a single part of the setup interview, name that part after the `--redo` flag:

```
/litigation-legal:cold-start-interview --redo <section>
```

To run the whole interview, which you can do at any time, use the `--full` flag:

```
/litigation-legal:cold-start-interview --full
```

Both commands appear in the closing message of the quick start path, so choosing the 2-minute setup does not lock you into its defaults.